**Our transformation office wants to start ranking agent ideas next week. Does Anthropic suggest settling anything before that?**

Yes. The playbook from Anthropic's forward deployed engineering (FDE) team says a company needs to define its AI strategy and its expected place in the AI ecosystem before prioritizing use cases. Successful agent programs, it says, start with a clear ambition and alignment between company leadership and the transformation office on how far and how fast to go, and how to prepare the organization. Ambition shapes which use cases get prioritized and how close to the frontier they are. Pace shapes the approach: a company can transform piece by piece, run transformation in multiple places at once, or even spin up a mirror of the organization built from the ground up in an AI-native way.